A two-person ops team at a design agency doesn't want to edit a model list every time a release comes out. They'd like developers to pick up newer versions whenever the server is upgraded.

The Claude apps gateway allows this when the `models` block in `gateway.yaml` lists no Opus and `auto_include_builtin_models` is on. In that arrangement, developers can move to newer versions as the gateway is upgraded. There is one exception: Opus 5.6 and Sonnet 5.6 are never offered this way and must be listed explicitly in `models`, with Claude Code v2.1.354 or later on the gateway server.

Listing no Opus differs from offering no Opus. Developers who sign in through `/login` normally start on Opus, but if the gateway offers none at all, they start on Sonnet.